**Recovering an unfinished turn on a message thread**

On a message thread, an unfinished turn with no usable resumption token is recovered by sending the full conversation in a new create request, unless the only addition is a `user` message. If that request returns `thread_not_found`, the full conversation goes in a new create request after all. This is one of the special rules that apply when Resumable Messages, the Claude API beta under header `resumption-2026-10-08`, meets other features. Tools, the SDK and the Message Batches API have such rules too.